**Q: We attached our own KMS key to an Enterprise Frontier Safeguards workspace on Claude Platform on AWS. CloudTrail shows fewer key events than the API requests we sent. Shouldn't there be one per request?**

No. After a customer-managed key takes effect on a workspace using Enterprise Frontier Safeguards (EFS, in beta), CloudTrail records `Encrypt` or `Decrypt` calls on it, but there isn't one for every request.

The thing to verify is the caller. On any call made from outside your team, `userIdentity.invokedBy` should be `aws-external-anthropic.amazonaws.com`. That value is the AWS service principal allowed by your key policy. If you find a different outside caller, contact your Anthropic account team.